**Where does incognito chat usage end up when I group spend by a chat tag? Ours is mandatory, if that matters.**

It lands in the rows where `tags.claude_apps`, the chat and session tag field, is `null`. Usage and Cost Analytics API reports by project and project tag (beta, header `analytics-usage-cost-2026-08-24`) put usage from a chat or session with no value for the tag in those rows, and every incognito chat belongs to that group.

Making the tag required doesn't remove them; rows with no value are still expected. They also hold usage in a project that had no value for the tag, even if the chat or session had a value before it moved into that project.